**Comparison: found, chosen, generated and guarded values in a Zoom Meeting SDK app**

The Zoom plugin, a partner-built Claude plugin in Anthropic's knowledge-work-plugins repository, includes a Meeting SDK reference on environment variables. Four of the values that it describes show how differently each one is obtained and handled.

| Value | What it is | How it is obtained or handled |
| --- | --- | --- |
| `ZOOM_MEETING_NUMBER` | Meeting to join or start | Found in the invite, web portal or Meetings API |
| `ZOOM_ROLE` | Signature role | Set by app logic |
| `MEETING_SDK_JWT` | Generated signature | Generated server-side at runtime |
| `ZOOM_SDK_SECRET` | Signature generation secret | Kept out of frontend and mobile clients |

The meeting number is a value that you find. It is required per flow, and the reference offers three places to get it: the Zoom meeting invite, the Zoom web portal or the Meetings API.

The role is a value that the app chooses. It is conditionally required, with `0` meaning attendee and `1` meaning host.

`MEETING_SDK_JWT` is a value that the app generates. The reference classes it as runtime-only instead of listing it with the standard `.env` keys, and it says that the signature should be created on the server and kept short-lived.

The secret is a value to guard. `ZOOM_SDK_SECRET` is used to generate Meeting SDK signatures, and the reference's warning is unconditional: it must never be exposed in a frontend client or a mobile client.